**Q: I expected tool output in MCP sampling to go in a message with a special "tool" role. What's the actual shape?**

In Model Context Protocol sampling, tool output goes in a `role: "user"` message as `tool_result` blocks. Each block's `toolUseId` matches the `id` of the `tool_use` block it answers, and its `content` is an array:

```json
{
  "role": "user",
  "content": [
    {
      "type": "tool_result",
      "toolUseId": "call_abc123",
      "content": [
        { "type": "text", "text": "Weather in Paris: 18°C, partly cloudy" }
      ]
    }
  ]
}
```

This answers the `tool_use` block whose `id` is `call_abc123`. A user message with tool results MUST contain only tool results, with no text, image or audio blocks mixed in alongside them. The server sends it in its next `sampling/createMessage` request. Protocol version `2026-07-28` deprecates sampling, and new implementations SHOULD NOT adopt it.